**Finding token usage in batch output**

To total the tokens of a Claude Message Batch, read `input_tokens` and `output_tokens` from the `usage` object within each succeeded result's `message`. Beside `usage` sit fields like `id`, `role`, `model`, `content`, `stop_reason` and `stop_sequence`. Every line can be parsed separately, as each is a valid JSON object for one request. This line-per-request format is `.jsonl`:

```jsonl
{"custom_id":"my-first-request","result":{"type":"succeeded","message":{"id":"msg_01FqfsLoHwgeFbguDgpz48m7","type":"message","role":"assistant","model":"claude-opus-5-6","content":[{"type":"text","text":"Hello! How can I assist you today? Feel free to ask me any questions or let me know if there's anything you'd like to chat about."}],"stop_reason":"end_turn","stop_sequence":null,"usage":{"input_tokens":10,"output_tokens":34}}}}
```